# Design note: OpenTelemetry additions in Claude Desktop for third-party deployments

Third-party (3P) deployments of Claude Desktop can export telemetry to a collector that speaks OTLP, the OpenTelemetry protocol. Two October 2026 releases added events and a size control that are worth planning for together.

**Import events.** Version 2.26454.0 (2026-10-06) added `desktop_claude_ai_import` to the desktop OpenTelemetry export at log level `info`. One event was logged for every Claude.ai history import, whether the user made it by sign-in or from a file. The organization that the history came from was named for imports made by the built-in Claude.ai sign-in.

**The policy that pairs with them.** The same release added `claudeAiImport.allowedOrganizationUuids`, a list of the Claude.ai organizations from which users could import chat history. When it was set, file import was turned off and users could import only by signing in to Claude.ai, from a listed organization. The key restricted the imports, and the event recorded the ones that took place.

**SSH sandbox events.** A second event from v2.26454.0 went to the OTLP collector when an SSH host wasn't running the sandbox that the configuration asked for.

**Content length.** Version 2.31226.0 (2026-10-08) added `otlpAttrMaxChars`, the length at which Cowork tasks and Code sessions cut captured content in the export. A raw API body is one example of such content.

| Property | Characters |
|---|---|
| Minimum | 256 |
| When unset | 61,440 |
| Maximum | 15,000,000 |

A team that found exported API bodies ending at 61,440 characters could raise the value within that range, and a team that wanted shorter content could lower it as far as 256.